**My MCP server doesn't do OAuth, it just wants a fixed token. What JSON do I send to store that in a vault for Claude Managed Agents?**

Create a static bearer credential. Send this body to `POST /v1/vaults/{vault_id}/credentials` on the Claude API, with the beta header `anthropic-beta: managed-agents-2026-04-01`:

```json
{
  "auth": {
    "type": "static_bearer",
    "token": "bearer_exampletoken",
    "mcp_server_url": "https://example-server.modelcontextprotocol.io/sse"
  },
  "display_name": "Example credential",
  "metadata": {
    "environment": "production"
  }
}
```

Inside `auth`, `type` selects the credential kind, `token` is the value sent to the MCP server (such as an API key or personal access token), and `mcp_server_url` is your server's URL. `display_name` and `metadata` sit at the top level, beside `auth`, and both are optional. The token isn't returned in the response.